`bloodwork-reference` is a skill in the Bloodwork plugin, which is listed in the Claude marketplace. It looks up blood tests in the Bloodwork reference. The lookups cover four kinds of information: what a marker measures, that marker's published reference ranges, the tests that make up a panel, and the tests followed for a condition.